**Q: So in the Long-Horizon Coding Agent Demo, votes only set the priority, and a request still needs someone with authority to sign off before it gets built. Have I got that right?**

That's right. In anthropics/riv2025-long-horizon-coding-agent-demo, work starts when a user creates a GitHub issue containing a feature request. Other users vote with reactions, which prioritizes what gets built. Approval is a separate step: an authorized user approves the issue by adding a reaction, and the usernames permitted to do so are listed in the `AUTHORIZED_APPROVERS` variable. An issue poller runs every 5 minutes and detects the approved issues, sorted by votes.